**`claude -p` exits because `~/.claude.json` is damaged**

*Question:* Our nightly job runs `claude -p` and died because `~/.claude.json` was corrupted. Nobody was around to fix it. Can Claude Code recover by itself?

*Answer:* It can if you opt in. Claude Code 2.1.348, dated December 15, 2026, added the environment variable `CLAUDE_CODE_RESTORE_CONFIG_FROM_BACKUP`. With it set, `claude -p` restores a damaged `~/.claude.json` from that file's newest good backup instead of exiting. Set the variable in the environment of your nightly job so the run can carry on. The restore depends on the variable being set, and it was announced for `claude -p` runs. Run `claude --version` on the job's machine to confirm that it has 2.1.348 or later.